**Q: My app needs Claude to follow the same procedure on lots of different API calls. Is there some way to define it one time and reuse it?**

Yes, Skills are the Claude Platform feature for this. A Skill packages a procedure once so that it can be reused across API calls. Skills are one of several ways to extend an agent, and each serves a different need: built-in tools such as web search run on Anthropic's infrastructure, MCP servers connect Claude to third-party tools, and Skills hold a reusable procedure. The Claude Academy course Claude Platform 101 teaches all three.